The rental function in a bike-share app takes a station and a bike type, and nothing else. Yet the backend sometimes rejects a call from Claude because it includes an extra field for helmet size, which the developer never defined. The current workaround strips unknown fields by hand before the function runs.

In Claude API tool use, a parameter that doesn't exist in the tool's schema most likely comes from model over-generation without strict mode: Claude produces more than the schema lists. The fix is to enable strict mode by adding `strict: true` to the tool definition. One condition applies. The schema must be in the subset that strict mode supports, so the developer checks the rental tool's schema against the Claude API's JSON Schema limitations before adding the setting.